**Showing a change as a diff in a Claude Code mod**

When a Claude Code mod needs to show what was removed and what was added, it writes the change as unified diff hunks, and one string can hold a single hunk or several. That string goes in the `source` prop of the `Code` element, and `format: 'diff'` tells Claude Code to draw it as a diff. The VS Code extension does not shade the result and shows only plain text. In JavaScript:

```javascript
Code({
  format: 'diff',
  source: '@@ -1,3 +1,3 @@\n # Mods\n-A mod is a plugin.\n+A mod is a plugin that runs code.\n Read on.',
})
```